SEP-1034, a Final Model Context Protocol (MCP) proposal created on 2025-07-22, extends default values to three more types in the elicitation schema: StringSchema, NumberSchema and EnumSchema. Elicitation lets an MCP tool ask the user for information when it needs it, and these schemas describe the fields being requested. Before this proposal, BooleanSchema was the only type that supported a default in elicitation requests. The proposal is a historical record of the accepted design, and the current MCP specification is authoritative for requirements.